**Where the extra round trip in tool use comes from**

An additional request/response cycle appears in a Claude API tool loop whenever Claude asks for one tool, waits for its result, and only then asks for the next. This is sequential tool calling, and it can still occur on some prompts or models. It is the less common case: when a question plainly requires several tools, current models generally request them together without being told to, as `claude-sonnet-5-5` did in a Claude Cookbook recorded run (recipe dated March 5, 2025). That all-at-once behavior is known as parallel tool use.